Cell-level citation and verification states, the pattern beneath a claim chart or element chart in Anthropic's claude-for-legal repository, did not originate in the litigation plugin. They belong to `corporate-legal:tabular-review`. The `litigation-legal` plugin's `/claim-chart` skill builds on that skill and says so directly: "A claim / element chart is a specialized tabular review."